**Our team is looking at the Zoho Desk plugin for Claude, and I've been telling everyone its search only covers tickets. Am I right, or can it find customers and companies too?**

Search goes further than tickets. The Zoho Desk plugin in the Claude marketplace has three search tools: searchTickets, searchContacts and searchAccounts, one each for tickets, contacts and accounts. These are MCP tools, the named operations that the plugin provides to Claude. Accounts and contacts also have retrieval tools of their own, getAccount for an account and getContact for a contact. In addition to searching and retrieving, the plugin includes createTask, which is for creating tasks.